**Claude Cowork: task duration**

Claude Cowork tasks can run for a while, and how long depends on the complexity of the work. Anthropic's Claude Cowork product guide gives users two options during that time. They can monitor the task if they want to, or they can close the window and come back when Claude is done.